**Claude is off in a channel: which level did it?**

A channel read with inherited values shows `enabled` as `false`. The matching origin entry reveals who is responsible:

```json
"enabled": {
  "type": "slack_workspace",
  "slack_workspace_id": "slws_011CZkZnWa7xPc3uJfZe5LgT"
}
```

Here the workspace turned Claude off. A value set on the channel would read `slack_channel` with a `slack_channel_id`, an organization-wide Slack default would read `slack_default`, and a built-in value that no level set would read `default`. This field is the source type in `sources`, part of the Claude Tag API (beta, Claude Enterprise only).